A memory store used as a resource of a Claude Managed Agents deployment has to belong to both the organization and the workspace of the caller. The store is referred to by an ID that begins with the prefix shown in `memstore_...`. When a deployment is read with the Anthropic Terraform provider's `anthropic_beta_deployment` data source, that ID is found in `resources.memory_store.memory_store_id`.